**Exercise: how many denied events should CloudTrail show after a CMEK setup?**

*Problem.* A company on Claude Platform uses an AWS KMS key as its customer-managed encryption key (CMEK). In one afternoon an administrator clicks **Verify** on the key in the Claude Console, then attaches the key to two workspaces. AWS CloudTrail shows 13 access-denied errors for the key. How many does Anthropic's checking explain?

*Step 1: count the checks.* On Claude Platform and Claude Enterprise, Anthropic checks a key on each verification, on each attachment to a workspace, and on each view of the key on claude.ai. The afternoon held one verification, two attachments and no views on claude.ai, which makes three checks.

*Step 2: multiply.* Every check leaves four expected access-denied errors, so three checks leave 12. One event is unexplained.

*Step 3: find the odd event.* The count shows that an extra event exists but not which one it is. The expected errors can be recognized by three values that occur together:

| Field | Expected value |
| --- | --- |
| `userIdentity.accountId` | `915198916910` |
| `requestParameters.encryptionContext.associatedData` | `Y21lay12YWxpZGF0aW9u` |
| `resources.ARN` | `arn:aws:kms:<REGION>:<AWS_ACCOUNT_ID>:key/<KEY_ID>` |

The account ID `915198916910` marks an event as an expected check error only when the other two rows match as well. The `associatedData` value is also insufficient alone, because any caller can set it.

*Answer.* Twelve events match all three rows and come from Anthropic's checks. The thirteenth carries a different `userIdentity.accountId`, so it isn't one of the expected errors and needs its own investigation.